**Replacing a hand-written dispatcher for your own tools**

A warehouse assistant lets an agent check stock through a function in the company's Go service. The developer has written code that watches for each request, calls the function, posts the answer back and reopens dropped connections, and it has become tedious to maintain.

For Claude Managed Agents (beta, under `client.Beta.Sessions`), the Go SDK has a session tool runner that does these jobs. It runs the custom tool calls that are allowed, sends their results to the session and reconnects. A custom tool here is one the application's own code executes, such as the stock lookup.

The runner is created with `client.Beta.Sessions.Events.NewToolRunner`, which takes a context, the session ID and `anthropic.SessionToolRunnerOptions` listing the tools. The application still needs its own event loop beside it, since the runner neither sends tool confirmations nor shows the agent's messages.